`.claude/agents/` and `~/.claude/agents/` are the directories whose files you edit to create and change custom subagents in Claude Code. A custom subagent is a reusable specialist: a delegated worker that does a side task in its own context. Editing the files by hand is one of two options. The other is to ask Claude to create or edit the subagent for you.